Gathering all of a person's context from another AI service in one chat, ready to paste into Claude, is the job of the recommended memory export prompt. The service is told, "Do not summarize, group, or omit any entries," and to put everything in one code block for easy copying, writing each line as `[date saved, if available] - memory content`. Requested categories include response instructions, personal details, projects and goals, tools, languages and frameworks, preferences and corrections, and anything else stored, worded verbatim where possible. Its final line asks whether that is the complete set or if any remain.